**Porting guide: taking a Python Okta integration to other Anthropic SDKs**

A team that federates an Okta service app to the Claude API in Python, and now wants the same setup elsewhere, needs to find where each SDK accepts the identity token. In Workload Identity Federation (WIF), the identity token is the Okta-signed JWT that is exchanged for a short-lived Anthropic access token.

The Python starting point is `WorkloadIdentityCredentials`, imported from `anthropic` and supplied as `credentials=` to `anthropic.Anthropic(...)`. Its arguments are `identity_token_provider`, `federation_rule_id`, `organization_id`, `service_account_id` and `workspace_id`. The first receives the function that requests a token from Okta, written without parentheses so that the function itself is passed: `identity_token_provider=fetch_okta_token`. After that, `client.messages.create(...)` is called as usual.

| Language | Where the Okta token goes |
|---|---|
| Python | `identity_token_provider` |
| TypeScript | `identityTokenProvider` |
| Go | `option.WithFederationTokenProvider()` |
| Java | `IdentityTokenConfig` |
| C# | `IdentityTokenProvider` |
| PHP | `identityProvider` |
| Rust | `.identity_token()` |

The names cannot be derived from one another by changing case. PHP drops the word "token", Go speaks of a federation token provider, and Java names a config type.

Refresh behavior also needs attention during a port. Where the option takes a token provider, the SDK calls that provider whenever the Anthropic access token is close to expiring. The ported provider should fetch a new Okta token on each call and must not hold on to one indefinitely.

Shell scripts that use the `ant` CLI follow a different pattern. The Okta token is kept in the file named by `ANTHROPIC_IDENTITY_TOKEN_FILE`, which the CLI rereads on every exchange. For a long-running shell, a timer should keep that file refreshed.